Step 4 of the skill in Anthropic's single-agent-loop-kit GitHub repository is titled "Keep a subagent, called as a tool". It applies to a subagent whose verdict is `as-tool`, and to any subagent that lost its fold comparison, meaning the test of turning it into a skill and tools inside the main agent. The subagent keeps its own context. What changes is how it is reached: the main agent calls it like any other tool, receives a structured result and stays in charge of the conversation. The kit calls this a safe early step because the subagent needs no rewrite.